The offline installer for Claude Desktop on third-party (3P) has a fixed download URL for each platform and architecture, and each URL serves the current installer:

`https://claude.ai/api/desktop/<platform>/<arch>/offline/latest/redirect`

- `win32/x64` and `win32/arm64` serve a `.msix` for Windows on x64 and Windows on Arm.
- `darwin/arm64` serves a `.dmg` for macOS on Apple silicon, and `darwin/x64` serves one for macOS on Intel.
- `linux/x64` and `linux/arm64` serve a `.deb` for Linux (Ubuntu), which is in beta.